**Report-builder workbooks are built by script**

The output template of the report-builder skill, from Anthropic's small-business plugin, tells Claude how to construct the XLSX workbook that accompanies each chat summary: "Build the workbook with a script rather than assembling cells by hand." It offers two reasons for the instruction. A script is faster, and it reruns identically the next month.